The check-in that ends the upkeep step (Step 5) of Anthropic's single-agent-loop-kit covers four items: what was deleted, what the audit from `/claude-api prompt-audit` proposed, the comparison for the round, and the ownership file. It also comes with the kit's definition of done. The plan is finished when every row is ticked or has a written reason for staying as it is.